Farmers using a crop advisory app often tap "send" twice, because the screen stays blank until the agent's whole answer lands at once. The app reads the session's event stream and displays each `agent.message` event, which carries the complete message.

Event deltas in Claude Managed Agents, added to session event streams on June 30, 2026, address this gap. They are previews of an agent message's text as it is generated. They were opt-in, so a stream had to ask for them by adding the `event_deltas[]` query parameter to this endpoint:

```
GET /v1/sessions/{session_id}/events/stream
```

With the parameter present, `event_start` and `event_delta` events arrived before the complete `agent.message` event. The app can show the previewed text as it comes in and then display the finished message when `agent.message` arrives.